`CMA_prompt_versioning_and_rollback.ipynb` teaches server-side prompt versioning for Claude Managed Agents and is part of the anthropics/claude-cookbooks repository. The steps are to create v1, evaluate it against a labelled test set, ship v2, detect a regression, and roll back by pinning sessions to version 1. On the API side it covers `agents.update` and version pinning on `sessions.create`. It also discusses where the review gate moves when prompts are not code.